**Worked example: a browser task that meets a login screen**

This example traces one hypothetical task through the 1Password integration for Claude, which Anthropic announced as a beta for Mac on July 16, 2026.

Priya works at a company on Claude's Team plan. Before she could use the integration, two things had to happen. An Owner or Primary Owner turned it on first, as Team and Enterprise plans require. Priya then installed and set up the required apps and extensions and connected 1Password in Settings > Connectors.

She gives Claude a browser task on a website where she has an account. Partway through, the site asks for a sign-in. The integration exists for this moment: Claude can sign in with her 1Password logins, so the task does not stall at the login screen.

The decision about the sign-in belongs to Priya. 1Password shows her which item, meaning which stored entry, Claude requested, and she can approve, swap or deny it with biometrics. Suppose she keeps two logins for the site and Claude asked for the one she did not intend. She swaps it for the other.

1Password then fills the login outside Claude's view. Had the task called for a one-time code, 1Password would have filled that outside Claude's view as well. Claude continues the work, and when the task ends, the access ends with it.